**A partner team owns the DNS name of a private MCP server we need, and I can't touch their records. Any way to connect from self-hosted Claude Managed Agents?**

Yes, by IP address. Add the Model Context Protocol (MCP) server's address to `mcp.allowed_hostnames`, apply the change, and write that address in the agent's MCP server URL in place of the name. The same method covers private servers located outside `10.0.0.0/8`, `172.16.0.0/12`, and `192.168.0.0/16`.

Two conditions come with it. First, the MCP server's certificate must include the IP address, so ask the partner team whether theirs does. Second, your other allowed MCP servers are able to redirect requests to a listed address. Add it only if you trust every one of them.